**Forced tool choice and its two substitutes on Claude Fable 5.2**

Forced tool choice means a `tool_choice` of `any` or `tool`. Claude Opus 5 and Claude Opus 4.8 accept it, while Claude Fable 5.2 returns a 400 error. Migrated code has two substitutes:

1. `tool_choice` of `auto`, an explicit instruction, and tools marked `strict: true`.
2. JSON outputs.

Organizations with customer-managed encryption keys are the exception, because neither strict tool use nor JSON outputs is available to them on Claude Fable 5.2. They use `auto` with the instruction and validate the tool input in their own code.